The CMS Coverage integration for Claude relies on Claude's ability to use remote connectors. The integration gives Claude access to the CMS Medicare Coverage Database for Medicare Part B coverage policies, and remote connector support is the capability it is built upon. In the Claude settings it appears among the connectors under the name "CMS Coverage".